Comparing only the input and output columns of a price list, the developer of a long-running agent for a robotics firmware repository estimates a modest gain from upgrading Claude Opus 5 to Claude Opus 5.5. The estimate omits cache reads, the rate for prior prompt content reused through prompt caching, which an agent pays again at each new turn.

Claude Opus 5.5's token prices are lower than Claude Opus 5's, and the drop is largest for cache reads. The frontier tier showed a similar pattern: in Anthropic's SWE-bench Pro upgrade comparison, most of Claude Fable 5.1's measured saving came from its lower cache-read price.

To estimate properly, the developer should keep prompt caching on, split recorded usage into cache reads, cache writes and output, and price each part at the candidate model's own rates. Cache-read prices differ by model, so no single figure covers them all.